An amateur astronomy planner asks Claude Opus 5.6 to order a night's telescope targets. The developer shows elapsed seconds during the wait but would prefer a number that reflects how much reasoning has happened.

The Claude API can stream an estimated token count, a beta feature. Sending the `thinking-token-count-2026-05-13` beta header with a streaming request adds an `estimated_tokens` field to `thinking_delta` events, which arrive as the delta of a `content_block_delta` event:

```sse
event: content_block_delta
data: {"type":"content_block_delta","index":0,"delta":{"type":"thinking_delta","thinking":"","estimated_tokens":150}}
```

Here `thinking` is empty and the estimate is 150, meaning roughly 150 reasoning tokens since the previous estimate. The field is `null` on events with no estimate. Claude Opus 5.6 and Claude Sonnet 5.6 provide estimates with any `display` value, while other models provide them with any value except `"summarized"`.